Sync off, pods gone, Application deleted: that order retires one kind of old install when a Claude Enterprise MCP tunnel with the banner "This is a beta tunnel" is replaced. The middle part uses these commands, with the old install's name and without the `&&` and `helm uninstall` that a Helm install adds:

```bash
kubectl -n mcp-tunnel scale deployment/mcp-tunnel --replicas=0
kubectl -n mcp-tunnel wait --for=delete pod --timeout=330s \
  -l app.kubernetes.io/instance=mcp-tunnel,app.kubernetes.io/component=gateway
```

A command naming `mcp-tunnel-3` would hit the new install instead. This is the procedure for installs managed by Argo CD.